**Q: What frame rate should I expect when pulling raw video out of a Zoom meeting on Windows?**

Plan for roughly 30 frames per second at HD resolutions. The Windows Meeting SDK raw video capture guide in the Zoom plugin for Claude (`partner-built/zoom-plugin` in the `anthropics/knowledge-work-plugins` repository) says raw video typically arrives at about 30 fps at 720p and also at about 30 fps at 1080p. Lower resolutions typically arrive at about 15–30 fps. These are typical, approximate rates. Each frame comes in YUV420 (I420) format through the `onRawDataFrameReceived` callback, and the guide advises handling frames quickly so that none are dropped.